**The same style guide, sent thousands of times**

A newsroom's copy-editing helper puts a long house style guide in front of every article it checks. The developer is evaluating Claude through an official OpenAI SDK and is searching for a way to have that repeated text cached between requests.

The feature she wants is prompt caching, and the OpenAI SDK compatibility layer for the Claude API does not support it. Prompt caching requires the native Claude API.

The compatibility layer still serves the purpose it is primarily intended for, which is testing and comparing model capabilities. She can use it to judge how well a model such as `claude-sonnet-5-6` applies the style guide. To cache the guide, she moves the helper to the native Claude API, which offers the full feature set, including PDF processing, citations and thinking.